Imagine working in a subdirectory of a repository that has its own `.claude/agents/` folder, while the repository root has another. Subagents from both folders are found, and if each defines the same `name`, the copy nearer to your working directory is the one that runs. This follows from how Claude Code discovers project subagents: it climbs from the current working directory up to the repository root and reads each `.claude/agents/` it passes.